The **Share** button above a Claude Science result creates a link to that one result, such as a figure, table, or protein structure, without sharing the chat. Open the result in your chat on a computer, select **Share**, and choose who can see it. Not every result has the button. SVG figures lack it, and on individual plans so do PDFs made with LaTeX.